A crossword-app studio saved the newest portion of a giant desktop session before its backwards read was refused as too large. The developer must now fetch everything from the beginning without timing out or storing messages twice.

With Claude's Compliance API, a newest-first read of a local session (run on a user's machine) that fails with `transcript_page_read_limit_exceeded` is recovered by a new walk, meaning one pass through the session's pages, in oldest-first order:

```text
GET /v1/compliance/apps/sessions/local/{session_id}/messages?order=asc
```

Dropping `order` altogether works too. The first request carries no `page`. Each later request passes the previous `next_page` value as `page`, and the walk ends when `next_page` is `null`. Give the HTTP client a request timeout of 5 minutes or more for this walk. A message keeps the same `id` in both directions, so use `id` to skip the ones already saved.